**Q: Weird one. I was running design-space-explore, geometry I never asked for showed up in Fusion, and then a read-only call failed with "cannot modify." What's going on?**

Those two symptoms match a failure mode that the `design-space-explore` skill in the Claude for Manufacturing plugin describes: the Autodesk Fusion connector replays an earlier script. When that happens, geometry nobody asked for appears, or read-only calls fail with "cannot modify." Either symptom can point to it. The skill's instruction to Claude is to stop and ask the user to restart Fusion. It points to its `reference/cad-adapter.md` file, which covers the CAD interface and the connector behaviors that break a naive script.